Getting a full view of one client's estate in seconds, without moving between tabs or searching through PDF files, is something a financial advisor can do from inside Claude, according to a listing in the Claude marketplace. The lookup covers any client in the advisor's book. That claim comes from the listing for Wealth.com, an estate-planning plugin for advisors and their teams.